**I figured pushes from a bot wouldn't start our pipelines, and that workflow files would be off limits. Is either true for Claude Tag?**

Neither holds in a repository granted **Read and write**. When Claude Tag, acting in a channel as the Claude GitHub App, pushes a branch or opens a pull request, your `push` and `pull_request` GitHub Actions workflows trigger just as they would for any other author.

Workflow definitions get no special treatment either. Claude can edit files under `.github/workflows/` and open a pull request containing the change, as it would for any other file in the repository. This all depends on the grant level: in a channel where the repository is **Read-only**, the Claude GitHub App can't push or open pull requests.